Anthropic's article "Deploying Claude across the legal industry" (May 15, 2026) assigns four Claude products to different parts of a legal team's work. Chat is for chat and research. Claude Cowork is for matter-level work that spans files and apps. Claude for Microsoft 365 is for the hours spent in Word, Excel, PowerPoint, and Outlook. Claude Platform is for building and deploying custom legal applications.